# Worked example: four updates to one `multiagent` block

Claude Managed Agents (beta) merges updates into an agent's stored `multiagent` block as long as the type remains `multiagent_20261001`, which is not offered on Amazon Bedrock. Suppose an agent stores all three settings: dynamic workflows, delegation to subagents, and an advisor model.

```json
{
  "type": "multiagent_20261001",
  "workflows": {
    "type": "enabled",
    "predefined_agents": [{ "type": "agent", "id": "agent_01Lm4cV8yQ2tNs7XbKdR5h" }]
  },
  "subagents": {
    "type": "enabled",
    "predefined_agents": [
      { "type": "agent", "id": "agent_01J8XkN5uT3vHpLqRfWdY2" },
      { "type": "agent", "id": "agent_01HqR2k7vXbZ9mNpL3wYcT" }
    ]
  },
  "advisor": { "type": "enabled", "model": "claude-opus-5-6" }
}
```

Each update below starts from that state and also carries the block's own `type`, since every object sent requires one.

**Update 1** sends an enabled `subagents` whose `predefined_agents` holds just `agent_01J8XkN5uT3vHpLqRfWdY2`. The new list replaces the old one, leaving one subagent listed. `workflows` and `advisor` were left out, so their stored values survive.

**Update 2** sends `"advisor": null`. The setting and its contents revert to defaults, and the advisor's default is disabled.

**Update 3** sends `"workflows": {"type": "disabled"}`. Its `type` differs from the stored one, so it replaces the setting whole, and the fields it omits take defaults. Workflows stay off until some update enables them. Had the update sent `null`, workflows would be on, because enabled is their default. Delegation works the same way: `{"type": "disabled"}` turns `subagents` off, and `null` turns it on.

**Update 4** sends `"advisor": {"type": "enabled"}`. This one is incomplete. An enabled advisor needs its `model` in the request, as in `{"type": "enabled", "model": "claude-opus-5-6"}`.